Reduced effort works on token count, not on writing rate. When a Claude API request uses a lower effort level, the model spends fewer tokens, so each call ends sooner, while output speed (how fast tokens are written) remains about where it was. The saving is paid for with some capability. In a loop there is a further effect: the level usually changes the number of calls as well, so per-call timing does not give the whole picture.